Priya, a backend developer, once created a shortcut in one of her shell startup files so that typing `claude` launched an old install. She has since reinstalled Claude Code and wonders whether it checks for leftovers like that, and where.

It does. Both `claude update` and `claude doctor` scan shell configuration files for an outdated `claude` alias. The files they read are:

* `~/.zshrc`, or `$ZDOTDIR/.zshrc` when `ZDOTDIR` is set
* `~/.bashrc`
* `~/.config/fish/config.fish`
* on macOS, whichever of `~/.bash_profile`, `~/.bash_login`, or `~/.profile` exists first, checked in that order

Priya uses zsh with `ZDOTDIR` pointing at a dotfiles folder, so Claude Code reads the `.zshrc` in that folder in place of the one in her home directory. Her Mac has no `~/.bash_profile` but does have `~/.bash_login`, so that file is scanned and `~/.profile` is not.